**Q: Will Claude Desktop find the available Claude models on its own when we use OIDC sign-in through a Bedrock proxy?**

No. With identity provider sign-in for Amazon Bedrock, Claude Desktop on 3P (third-party inference) doesn't discover models. You list the model IDs yourself in `inferenceModels`. In a `.mobileconfig` payload, an entry for one model looks like this:

```xml
<key>inferenceModels</key>
<string>["us.anthropic.claude-sonnet-5"]</string>
```

The value is an Amazon Bedrock inference-profile ID. This differs from the bearer-token and credential-helper approaches, where the model list is optional. Identity provider sign-in is the mode turned on by setting `inferenceCredentialKind` to `external-idp`, and it requires Claude Desktop 2.7032.0 or later.